**Seeing which PR a session touched in `claude agents`**

*I run a handful of Claude Code sessions at once and lose track of which one is working on which pull request. I also remember the rows being full of raw tool calls. Is agent view any easier to scan now?*

Claude Code 2.1.205, from July 8, 2026, improved agent view (`claude agents`) on both counts. A session that edits, merges, comments on or pushes to an existing PR got a link to that pull request. The rows dropped the raw tool call text in favor of a colored state word plus a headline written by a classifier. In the same release, a session's peek began opening with full status, including the exact ask for blocked sessions.